The unified HIPAA configuration brings a risk to local work when a Claude Enterprise organization moves to it from chat only. Members' computers can permanently delete Code tab sessions in Claude Desktop, Cowork (local mode) tasks, and Claude Code transcripts and prompt history that have been idle for 30 days, or for the cleanup period the organization set. Deletion can start within minutes of the app next opening, so members should back up local work before the move.